**If I connect a tool like BigQuery to Claude Tag, doesn't the model get handed my credential so it can make the calls?**

It doesn't. Every Claude Tag channel task runs in an isolated sandbox, one for each Slack thread, and that sandbox holds no keys.

In an Anthropic-hosted environment, work that needs an outside system sends its request through Agent Proxy, which is the network boundary. Agent Proxy checks the request against your organization's rules and attaches the matching credential at that point. The key is added at the boundary, so neither the model nor the sandbox is given it.